**Where to tune memory-store sync for self-hosted sandboxes**

How often a self-hosted sandbox reconciles memory with its store, and whether local deletions carry over to the store, are both decided on the worker in Claude Managed Agents (beta). A Go developer fills in the struct `environments.EnvironmentWorkerOptions`. A TypeScript developer adds keys to the worker's options object. A Python developer has two places to choose from: the factory `client.beta.environments.work.worker()` or the constructor. In all three languages, these two settings are options of `EnvironmentWorker`.